**`PyJWKClientConnectionError` versus `PyJWTError` in `verify_token`**

`jwt.PyJWKClientConnectionError` and `jwt.PyJWTError` are handled differently in a JWT-based `verify_token` for the Model Context Protocol (MCP) Python SDK. The connection error is raised again, since a JWKS endpoint (where the authorization server publishes its signing keys) that can't be reached is an outage and says nothing about the token. Every other `PyJWTError` leads to `None`, which the SDK turns into a `401` challenge.

```python
try:
    ...  # fetch the signing key, then call jwt.decode
except jwt.PyJWKClientConnectionError:
    raise
except jwt.PyJWTError:
    return None
```